**Worked Example: Getting to Know an Unfamiliar Dataset with DataHub**

Suppose an analyst asks an AI agent to explain a dataset that neither has seen before, and the agent is connected to DataHub's MCP server. DataHub's listing in the Claude marketplace describes the server's capabilities and names its tools without describing each one, so the pairings below go by tool name.

**Step 1: Find it.** The agent uses the server's search, which covers datasets, dashboards and pipelines.

**Step 2: Understand it.** With the dataset located, the agent pulls its ownership, governance policies, quality signals and documentation. Among the server's tools, `get_entities`, `list_schema_fields` and `grep_documents` have names that point to entities, schema fields and documents.

**Step 3: Trace it.** Lineage is the record of where data comes from and where it flows. DataHub's MCP server traces it at two levels of detail, the table and the column, so the analyst's question can concern the whole table or a single column. The lineage tools are `get_lineage` and `get_lineage_paths_between`.

**Step 4: See it in use.** To show how data is actually used, the server surfaces real SQL queries. The SQL-related tools include `get_dataset_queries` and `draft_sql_for_tables`.

Two further tools on the server's list, `get_me` and `note_metadata_observation`, are also available to the agent, though this example does not call on them. After the four steps, the agent can report who owns the dataset, which policies and quality signals apply, how its tables and columns connect to other data, and what real queries against it look like.